**Third-party inference window is open in Claude Desktop. Now what?**

Fill in the provider, endpoint, and credential values in the **Configure Third-Party Inference…** window. Your administrator can give you these, or you can follow the guide for your provider: an LLM gateway, Amazon Bedrock, Amazon Bedrock Mantle, Claude Platform on AWS, Google Cloud's Agent Platform, Claude Models on Google Cloud (Anthropic managed), Microsoft Foundry, or the Claude API.

Next, click **Apply Changes**, and then click **Save & Restart**. The app relaunches, and its sign-in screen now has an option to start in Claude Desktop on third-party (3P) with the configuration you entered. This completes single-machine setup on that device.